`/portfolio-status`, a skill in Anthropic's litigation-legal plugin, tells Claude to offer a dashboard in two situations: when the portfolio holds more than about 10 matters, or any time the user asks. The offer is shaped for the portfolio rollup and covers counts by risk tier, a timeline of upcoming deadlines, and a sortable matter ledger showing status, conflicts check and last-touched date.